**Q: I review what tools can see in our Claude for Government deployment. Beyond role and settings, what organization data can the Ask Claude panel pull in?**

When a question calls for more than the administrator's role and the open organization's name and saved settings, Ask Claude reads further data from that organization:

- Members and their access
- Seat tiers and their names
- Seats
- Usage, limits, and credits
- **Readiness** steps

This holds for every administrator using the panel in the admin portal. One exception affects usage and credits: while the **Organization Analytics connector** setting is off and locked at the tenant level, Claude isn't given usage or credit reports. Claude also isn't given email addresses.